Yusuf, a freelance mobile developer, prefers menus to memorized arguments. He already adjusts Claude Code's effort level with the `/effort` slider and would like to switch on automatic multi-agent planning from the same screen.

The slider has a toggle for it, labelled **Ultracode**. Ultracode is the setting under which Claude plans a dynamic workflow, a background script that orchestrates many subagents, for each substantive task in the session. With the slider open, he presses `Tab` to flip the toggle and then `Enter` to apply the change.

If he opens `/effort` and finds no such toggle, that is because the slider offers it only when ultracode is available. Once it is on, each request uses more tokens and takes longer than it would without a workflow.